To keep things tidy, the author of a parcel-tracking assistant generates model names from a pattern: family, then version number, nothing after. The assistant runs on Claude Models on Google Cloud (Anthropic managed) and still uses two 4.5 models.

The pattern doesn't produce the listed IDs for those two, because both end in a date:

| Model | Model ID |
| :--- | :--- |
| Claude Haiku 4.5 | `claude-haiku-4-5-20251001` |
| Claude Opus 4.5 (deprecated) | `claude-opus-4-5-20251101` |

The author should store these two strings in full. Claude Opus 4.5 also needs a migration plan, since it is deprecated. Claude Models on Google Cloud (Anthropic managed) follows the Claude API's model lifecycle schedule, so the dates published for Claude API model deprecations apply here too, and those are the dates to plan around.